A response uploaded with a KMS key of your own choosing is unreadable to Anthropic, so people answering Enterprise Frontier Safeguards (EFS) review cases should let the S3 bucket's default encryption apply. To upload at all, they need two rights on the bucket's key, `kms:GenerateDataKey` and `kms:Decrypt`, in their IAM policies. They also need write access to the responses folder, which is `s3:PutObject` on `review-responses/*`.